**What to verify before a draft goes out**

A fundraising draft can look ready to send and still need a person's review. The reviewer confirms that all figures and claims trace to something checkable. Next, the reviewer makes sure that any missing figure, name, or date shows up as a placeholder in brackets. Last comes a search for facts that the user never supplied, with a request to Claude for the origin of any that turn up. These three checks are the review habit recommended for drafts from Claude for Nonprofits in Claude Cowork.